**`Invalid git URL`**

`Invalid git URL` appears in a Claude Code failure message when you add a marketplace (a plugin catalog), install a plugin, or run an update from a git address that Claude Code refuses. Every git address is checked before git runs. The check rejects an address whose protocol isn't supported, and one that git could read as naming a different server or folder than the address shows. Read the text that follows the address in the message, since it names what to change. Rewrite the address that way and rerun the command.